**I assumed the Claude Code installer always updates PATH, but `claude` isn't found after installing in a container build. Same thing happened in WSL. Why?**

The installer doesn't always update PATH, and both of your cases are among the exceptions. The Claude Code installer leaves PATH unchanged in these situations, among others:

- You ran it inside WSL.
- It ran in CI, meaning the `CI` environment variable is `true` or `1`.
- It had no terminal because its output was redirected, as with `> install.log` or in a container build.
- A different `claude` is still in PATH after the installer runs.

Add the install directory to PATH yourself if your shell can't find `claude`: `~/.local/bin` on macOS or Linux, or `%USERPROFILE%\.local\bin` on Windows. When another `claude` is the cause, check for conflicting installations.